An unfamiliar message shows up when a developer at a bakery wholesaler checks a freshly downloaded container image. The image is meant to link Claude to the order system. Her teammate suggests running it on a test machine anyway, just to see what happens.

The image belongs to a Claude Enterprise MCP tunnel release, and the check is release verification with cosign. Verification is a gate for both installing and running, so a Helm chart or container image that fails it must not be installed or run, and the test run is out.

The next step depends on what cosign printed. Two errors have fixes that she can try herself: `tuf refresh failed` and `no signatures found`. Her message matches neither, so she contacts the company's Anthropic account team and leaves the image unused.